**For our logs I've been estimating token counts from string length after each Claude request in Node. Is there a more accurate way?**

Estimating isn't necessary, because the response carries the exact numbers. In the Anthropic TypeScript SDK, the message returned by `client.messages.create()` has a `usage` property:

```typescript
const client = new Anthropic();

const message = await client.messages.create({
  max_tokens: 1024,
  messages: [{ role: "user", content: "Hello, Claude" }],
  model: "claude-opus-5-6"
});
console.log(message.usage);
// { input_tokens: 25, output_tokens: 13 }
```

The sample object shows the input token count as `input_tokens` and the output token count as `output_tokens`. Log `message.usage` after each call to record the exact usage of that specific request.